The Checkout.com MCP is the integration described on the Checkout.com plugin page in the Claude marketplace. According to that listing, it provides direct access to three things: documentation, guidance and operational tools. The listing says these serve two activities, onboarding and investigating payments, and that users work with them in natural language. The page's tagline is "Investigate, troubleshoot, and understand payment operations."